`created_at` and `expires_at` are two timestamps on the Message Batch object that the Claude API's beta `POST /v1/messages/batches` endpoint returns. Both are RFC 3339 datetime strings. `created_at` records when the batch of Messages requests was created. `expires_at` gives the time at which the batch will expire and end processing, and that time falls 24 hours after creation.